Checking which NF-e invoices are still pending, verifying tax document status and monitoring fiscal compliance are invoicing tasks that a Bling ERP user can carry out from Claude. They belong to the invoicing and fiscal capabilities of Bling MCP, the Model Context Protocol connector for Bling in the Claude marketplace. The plugin's tools in this area include `getNfe`, `authorizeNfe` and `generateSalesOrderNfe`.